**Q: Which failed plugin uploads actually left a version behind? I'm deciding what our pipeline should log for each server error.**

Log two categories. On a version upload, the Claude Enterprise Plugins API gives a definite answer for one server error: `503` with the code `registration_pending` means the version was stored, although its registration did not complete. A log line such as "stored, registration incomplete" is accurate.

Every other `5xx`, including a `503` without that code, leaves storage uncertain: the version might have been stored. Log those as "unknown" rather than "failed", and find out what happened. That check depends on the plugin's `latest_version_id` as it stood before the upload, so have the pipeline record the value before each call to `POST /v1/organizations/plugins/{plugin_id}/versions`.